Teams that built their bucket's IAM roles with their own tools, and used neither the CloudFormation nor the Terraform path, restore Anthropic's access by recreating each role under its original name. This applies to Amazon S3 customer-owned storage for Enterprise Frontier Safeguards (EFS), a beta feature. The trust policies and permissions must match those in the file that the **Connect storage** dialog supplied. Without a saved copy, the next step is your Anthropic account team.